`auth.claude.com` will not retrieve an authorization request from a URL that a developer hosts. Pushed authorization requests are unaffected by this: an app using signing in with Claude (beta) can post its parameters to `https://auth.claude.com/v1/oauth/par`, take the `request_uri` from the response, and add it to the authorization URL. No other case calls for `request_uri`. The discovery document expresses the no-fetch behavior by setting `request_uri_parameter_supported` to `false`.